**Self-hosting Claude Managed Agents with the default provider, the Claude API. Which retention rules govern what the server sends to the model?**

Your organization's existing ones. When the Claude API is the inference provider (the service that answers the server's model calls), the data retention agreement and settings that your organization has with Anthropic apply to what's sent and what the model returns. Anthropic's standard retention is described in its [commercial data retention policy](https://privacy.claude.com/en/articles/7996866-how-long-do-you-store-my-organization-s-data).

An organization with a legacy zero data retention (Legacy ZDR) arrangement has these calls covered the same way as its other Messages API calls. One exception to check: some models carry their own data retention requirement, which applies wherever they're offered.